**Q: So one person at Capitec rebuilt internet banking with Claude Code and shipped it to customers alone? That sounds wild for a bank.**

One engineer did the rebuild, but he did not take it to release alone. According to Anthropic's customer story on Capitec, the South African bank set a single engineer, who had never seen the codebase, to rebuild internet banking with Claude Code. That build reached a staff pilot in four months. Six engineers then hardened it for release, and Capitec's internet banking went to production in November 2026. The project was one of six AI experiments that Capitec chose on entering 2026, set up so the bank could learn what one person and a coding agent could do together.